**LSP plugin recommendation** is the title of a Claude Code dialog that offers to install a code intelligence plugin for you. Such a plugin connects Claude Code to a language server through the Language Server Protocol (LSP). The offer is made when a language server binary is already on your `PATH` and the plugin that uses it isn't installed. The dialog can appear after Claude edits a file.